**Server-managed settings for Claude Code plugins**

Server-managed settings are one of three ways to deliver Claude Code managed settings, alongside MDM policies and the `managed-settings.json` file. The administrator enters the plugin keys, such as `extraKnownMarketplaces` and `enabledPlugins`, as JSON on claude.ai at **Organization settings > Claude Code > Managed settings** (claude.ai/admin-settings/claude-code). Setting them there requires an Owner role in the Claude organization.